A freelancer is quoting a job for a bakery that wants order emails, attractive templates and fewer messages lost to spam. She needs to know what one email plugin for Claude actually contains before she counts on it. The Resend plugin in the Claude plugin marketplace includes five skills:

- `agent-email-inbox`, for systems where email content triggers actions
- `email-best-practices`, for spam problems, high bounce rates and authentication setup
- `react-email`, for HTML email templates built with React components
- `resend`, for the Resend email API
- `resend-cli`, for operating the Resend platform from the terminal

Matched against the bakery's list, order emails fit `resend`, the templates fit `react-email`, and the spam complaint fits `email-best-practices`. All five come with the one plugin, which she adds from its marketplace page with "Add to Claude".